Breakdown-diagnosis, a skill in Anthropic's Claude for Manufacturing plugin that ranks the likely causes of a machine failure, produces only drafts. A technician or a maintenance planner is the one who applies whatever it outputs. The skill instructs Claude to write nothing back to any system of record. One of its approval gates states the rule for tickets directly: "Never update a maintenance ticket automatically." The diagnosis is output that the technician applies.